A missing Git Bash matters for any Claude Code skill that depends on bash. Claude Code names the affected skill in the command-line error ``Skill <name> requires bash (`shell: bash` in frontmatter) but Git Bash was not found``. As the parenthesis in that message shows, the dependency comes from one line in the skill's frontmatter: `shell: bash`.